**Decision guide: is your Claude-powered app ready for hill-climbing?**

Hill-climbing means iterating on an app against a fixed eval, round by round, to move a number such as quality, cost or latency. Work through these questions before starting the `/claude-api hillclimb` flow.

**Is there an eval at all?** If not, stop. Changes made without an eval rest on hope alone. Run `/claude-api build-eval` first, and come back when you have a script and a baseline number.

**Who built the eval?** An eval that did not come out of `/claude-api build-eval` has never had the audit checks. Audit its cases, its runner and its grader before climbing. Passing the checks required ahead of round 1 does not complete the audit, since those are the must-pass subset of a longer checklist.

**What does the score measure?** It should measure the outcome you want to improve. A behavior you merely assume correlates with that outcome is not the same thing.

**Is the real outcome too expensive to measure every round?** In that case a behavioral proxy, a cheaper observable behavior standing in for the outcome, can drive the loop on two conditions. Say up front that you are using a proxy, and run the winning version on the real eval once at the end.

**Is a model migration the reason for the work?** If you are moving to a newer Claude model and tuning prompts for it, read up on the migration alongside the loop. Each proposed change has to allow for the new model's breaking changes and its behavioral shifts.